**Can this Managed Agents agent start workflow runs?**

Whether an agent is able to start workflow runs is expressed in the Claude Managed Agents beta Sessions API as a choice between two objects, told apart by `type`. When the agent lacks this ability, the value is a `BetaManagedAgentsMultiagentWorkflowsDisabled`:

```json
{"type": "disabled"}
```

When it has the ability, `type` is `"enabled"` and the value is a `BetaManagedAgentsSessionMultiagentWorkflowsEnabled`. Together these two variants make up the type `BetaManagedAgentsSessionMultiagentWorkflows`.